# Comparing the identifiers in a rate-limit entry

An entry returned in `items` by the `anthropic_workspace_rate_limits` data source of the Anthropic Terraform provider has five read-only attributes: `group`, `limits`, `models`, `rate_limit_id` and `workspace_id`. Here `limits` holds the workspace's limiter values for the group and `models` holds model names. The remaining three identify things, and they identify different things.

| Field | What it identifies | Notes |
|---|---|---|
| `workspace_id` | The workspace the entry applies to | String |
| `rate_limit_id` | The organization's RateLimit entry that this entry applies to | Holds that entry's `id` |
| `id` under `group` | The rate-limit group | Opaque, the same in every organization, never changes |
| `display_name` under `group.model_group` | The model group, in human-readable form | For display only; may change |

The `group` attribute describes the rate-limit group that the limits apply to. It has one nested attribute for each group type: `batch` for the Message Batches API, `files` for the Files API, `model_group` for a family of models, `skills` for the Skills API, `token_count` for the Token Count API, and `web_search` for the Messages API web search tool.

All six expose a read-only `id`, for example `rlg_01VPTCmyiu5ZLsWkcxYG2pY8`. Its stability sets it apart from an entry's own identifier, which differs per organization.

Only `model_group` has a second attribute, `display_name`, with a value such as `Claude Sonnet 4.x`. A configuration that needs to recognize a particular group can match on the group's `id`, which stays fixed, and keep `display_name` for labels that people read.